Each call in a growing conversation can store the history so far and let the next call reuse whatever has not changed. A system message added at the end of `messages` leaves the earlier turns identical byte for byte, so the reuse continues. Short conversations are the exception: until the minimum cacheable prompt length is reached, `cache_read_input_tokens` and `cache_creation_input_tokens` both show 0. This behavior is automatic prompt caching in the Claude Messages API, and the Python SDK enables it with one top-level argument.

```python
client = anthropic.Anthropic()

messages = [
    {"role": "user", "content": "Review process() in utils.py."},
    {"role": "system", "content": "From now on, include explicit type annotations."},
]

response = client.messages.create(
    model="claude-opus-5-6",
    max_tokens=1024,
    cache_control={"type": "ephemeral"},
    messages=messages,
)
```